**Default workspace: consequences of an archive**

The default workspace is where a Linked billing app's requests with customers' own access tokens run, inside your Claude organization. Linked billing is in beta on Claude Platform. Archiving this workspace has two effects to know in advance: every OAuth token that runs in it is revoked, and the archive can't be reversed. From the moment a first customer is linked, leave the app's default workspace unarchived.